Mem0's integration for Claude, which supplies persistent memory across sessions, provides 11 tools. Seven have "memory" or "memories" in their names: `add_memory`, `search_memories`, `get_memories`, `get_memory`, `update_memory`, `delete_memory` and `delete_all_memories`. Two refer to entities: `list_entities` and `delete_entities`. The remaining two refer to events: `list_events` and `get_event_status`. All of them appear under the Tools heading of Mem0's Claude marketplace listing.